Three parts of a Claude response help with debugging client-side fallback, the beta Claude Platform feature in which SDK middleware retries a refused request on models the developer lists. The `model` field and the `fallback` blocks together show which models ran for the request. The third part, `usage.fallback_credit`, shows whether the fallback credit applied. That usage check is made on a non-streaming response.